**"Which competencies weren't covered" in the debrief prompt**

"Which competencies weren't covered" is the part of the interview debrief prompt that asks Claude Cowork for what's missing. Cowork checks the scorecards against the competency rubric in the working folder, the folder it reads its files from, so the panel learns where it is deciding without evidence. Because the rubric and the interview plan sit beside the scorecards, both convergence and gaps are measured against the bar set for that particular role.